Writing a returns assistant for an online shoe store, a developer has one helper with a single `kind` argument and pastes it wherever the word `type` appears. Shoppers send photos of scuffed boots and PDF receipts, all uploaded to Claude Platform beforehand.

A Messages API content block that references a Files API file has two `type` fields with separate jobs. The outer one names the block kind: `"image"` for a picture, `"document"` for a PDF or text document. The one inside `source` is `"file"` in both cases, paired with `file_id`. With `image_file` and `uploaded` as Python SDK upload results:

```python
photo_block = {"type": "image", "source": {"type": "file", "file_id": image_file.id}}
receipt_block = {"type": "document", "source": {"type": "file", "file_id": uploaded.id}}
```

The helper should vary only the outer value. `client.files` needs SDK 0.124.0 or later and no beta header; Amazon Bedrock and Google Vertex AI lack the Files API.